**How often should we review Claude Enterprise spend? Is weekly the safe baseline?**

Monthly is the recommended starting point. After you've set the defaults, such as the default model and the effort caps, spend tends to shift slowly. One pass a month over the analytics dashboard, which shows spend by model, top consumers and where usage is climbing, is enough to spot a trend while you still have settings you can change in response. Weekly or biweekly reviews have their place while things are unsettled, for example early in a rollout, when a new surface or group is added, or when the budget has no headroom. They are a temporary tightening, not the baseline.